A consultant writes one prompt library for several clients, some on Claude Haiku 5.5, others on Claude Fable 5.1 and one still on Claude Haiku 4.5. She wants a way to pull clean data out of replies that won't depend on which model a client picked.

Two prompt-level techniques travel across all of them. The first is tags: tell Claude to place each JSON item inside named tags, then pull the contents out in code. The second is a stop sequence, which gets rid of text that comes after the JSON. Both work on every Claude model.

Assistant-message prefill, where the request ends with a partial assistant message, does not carry over. The legacy Claude Haiku 4.5 alone accepts it, while Claude Opus 5.5, Claude Sonnet 5.5, Claude Fable 5.1 and Claude Haiku 5.5 return a 400.